**Progress now, and a signal at the end**

Two questions come up while a Claude Managed Agents (beta) session handles a task: what is the agent doing at this moment, and is anything left? Streamed events answer both. As work proceeds, the application receives updates in real time, such as `agent.message` events carrying text and `agent.tool_use` events naming a tool. Once the agent has no further work, it emits a status event that a Python SDK loop can match on `event.type`:

```python
match event.type:
    case "session.status_idle":
        print("Agent finished.")
```

That event, `session.status_idle`, is the cue to stop reading.